A cloud sandbox, as Claude Managed Agents uses the term, is an isolated Linux container. It runs on infrastructure that Anthropic manages, and its job is to host the tools and code of a session. The contrasting option is the self-hosted sandbox, which sits on your own infrastructure and runs the agent's tool calls there while Claude still runs on Anthropic's side.